**We ship internal plugins to our Claude Enterprise members pretty often, and sooner or later one of those releases is going to break something. Can we automate the release and still back out if it goes wrong?**

Anthropic gives this scenario as its example use of the Plugins API. Your release pipeline uploads a new version of a plugin, and if something breaks, the pipeline switches members back to the version they had before. The rollback relies on the API's ability to choose which version members get. Publishing and setting versions both fall under the `write:plugins` permission, so the pipeline's Enterprise Admin API key needs it. The Plugins API is generally available to eligible Claude Enterprise organizations.